**Q: I've written reST docstrings for years. Which of my habits should I drop in anthropic-sdk-python, and should I clean up the old reST I find there?**

Docstrings and comments in this repository are Markdown, and its CLAUDE.md names four reStructuredText (reST) constructs not to write:

- roles such as `:class:`, `:func:`, and `:meth:`
- double-backtick literals
- `:param x:` fields
- directives such as `.. warning::`

Cleanup is limited. Convert the reST in a docstring you are already editing, and leave the others alone. The guide's words are "Don't churn the rest," so a sweep through the repository just to convert markup is not wanted.